Finding recently signed agreements and upcoming cancel-by dates each week requires knowing where a team stores its fully executed contracts. The deal-debrief and renewal-watcher agents run weekly sweeps that crawl that storage location. For this reason Claude asks about it at the very start of Part 4, ahead of any request to share agreements as seed documents. The question is scripted in the cold-start interview of the commercial-legal plugin, part of Anthropic's claude-for-legal repository on GitHub.